**Semantic versions and semantic prereleases in the MCP Registry**

Semantic versions and semantic prereleases are the two types of version string that the MCP Registry (preview) recommends most strongly for Model Context Protocol (MCP) servers. A plain semantic version looks like `1.0.0`. A semantic prerelease adds a suffix after a hyphen, as in `2.1.3-alpha`, `1.0.0-beta.1` and `3.0.0-rc.2`. Either kind goes in the `version` field of `server.json`.